**I opened the Claude panel in Chrome and there's no button to switch to Cowork. Is my install broken?**

Nothing is broken. In Claude in Chrome, clicking the Claude icon in the Chrome toolbar opens the side panel, and opening it starts a Claude Cowork session directly. The panel has no selector for switching between chat and Cowork, so you don't need to choose "Cowork" first. Just describe your task.

The side panel is available on all paid plans: Pro, Max, Ultra, Team, and Enterprise. Enterprise plans have an extra requirement. An owner needs to enable two things, Claude in Chrome and Cowork in the cloud, which is the mode where Claude's work runs on Anthropic's servers.